# Reference: Client Settings in the MCP Inspector web client

The MCP Inspector's web client separates configuration for one server from configuration for the whole installation. The second kind sits behind **Client settings** in the header. Every server shares it, and it is written to `client.json`, apart from two exceptions marked below.

| Setting | What it holds | Where it is kept |
| - | - | - |
| **Enterprise-Managed Authorization** | The enterprise identity provider's (IdP's) **Issuer**, **IdP Client ID** and **IdP Client Secret** | `client.json`, except the secret, which goes to the secret store |
| **OAuth Client ID Metadata Document** | A URL | `client.json` |
| **OAuth Redirect** | The **Callback path** | `client.json` |
| **Webhook receiver (Events)** | The public address of the Inspector's webhook receiver | Not saved |

**Enterprise-Managed Authorization.** Entering the IdP details does not change how any server authenticates. Each server has to opt in from its own OAuth Settings.

**OAuth Client ID Metadata Document.** The Inspector presents this URL as its client ID, and does so with authorization servers that support CIMD (Client ID Metadata Documents).

**OAuth Redirect.** The callback path is where the authorization server sends the browser back. It defaults to `/oauth/callback`. Change it when your client registration lists some other path; the redirect URI that results from your entry appears directly under the field.

**Webhook receiver (Events).** The address lasts as long as the Inspector process does. After a restart the saved settings are still in place, but this one has to be entered again.